Shared use and age decide whether a file that Claude gave a user outlasts its claude.ai chat. Use by another chat or project in the organization keeps the file from being deleted with the chat. A file given before October 8, 2026, can remain regardless of the method used to delete the chat. Outside those cases, almost all such files go along with the chat. These rules describe the unified Claude experience, and they apply to Claude Enterprise organizations that call the Compliance API's Delete chat.